Three things had to be in place before a request to `/v1/organizations/claude_tag/` would work. The organization had to be on Claude Enterprise, since Claude Platform (Claude Console) organizations were excluded. Its primary owner had to create an Admin API key in claude.ai with the `read:claude_tag` or `write:claude_tag` scope. And the request needed the beta header `experimental-claude-tag-2026-10-21`. These were the terms of the Claude Tag API beta, opened October 23, 2026 for managing Claude Tag settings in Slack.